Marcus manages a platform engineering group. He has read usage analyses before that left him with scattered observations and no clear next step, and the people who could fix the problems were never in the room.

Smart reports in Claude Enterprise, which analyze how a team works with Claude, end in one consolidated list of recommendations per report. The list includes recurring workflows to turn into skills and rules to add to the code repository. Any finding can be shared as an artifact with the people who can act on it. If a report on Marcus's group recommends a repository rule, he can share that finding as an artifact with the engineers who maintain the repository, and a recurring workflow can go to whoever will turn it into a skill.